**What turns an MCP server into a Claude Code channel**

Claude Code registers a listener for a server's pushed events only when the server declares itself a channel. Among the options a channel passes to the MCP SDK's `Server` constructor, two come from standard MCP (`instructions` and `capabilities.tools`) and two are specific to channels, which are in research preview. One of those, `capabilities.experimental['claude/channel/permission']`, is optional. The other is mandatory and takes only an empty object: `capabilities.experimental['claude/channel']`. In TypeScript the declaration reads:

```ts
capabilities: { experimental: { 'claude/channel': {} } },
```